A nightly job that classifies a large backlog of support tickets through the Batch API is billed below base rates: with Claude Sonnet 5, batch input and batch output are each 50% off. To put a budget on such a job, a developer needs the batch discount as well as the model's base price. The batch discounts appear in the full Claude Platform price list, the Pricing page at https://platform.claude.com/docs/en/about-claude/pricing.